MDM-deployed settings and managed settings files on your device don't reach the cloud environment where a Claude Code cloud session runs. They stay with the device they were deployed to. A self-hosted environment, in which sessions run on your organization's own runners, has an additional source: its sessions also read the managed settings file in the runner image. That file belongs to the runner image and is separate from the one on a user's device.